**Which prompting technique gets Claude's hallucination rate to zero? Management wants a guarantee before a big investment decision.**

None of them does. The techniques for Claude are allowing it to admit uncertainty, grounding answers in direct quotes, requiring citations, chain-of-thought verification (reviewing summarized reasoning in `thinking` blocks), best-of-N verification (comparing repeated runs of one prompt), iterative refinement through follow-up prompts, and external knowledge restriction (limiting Claude to provided documents). They significantly reduce hallucinations, which are factually incorrect or context-inconsistent statements, but they don't eliminate them entirely.

So the accurate message for management is a substantial reduction, not a guarantee. Critical information in Claude's output should always be validated, and that applies with particular force to high-stakes decisions like the investment you describe.